`--from-pr`, a Claude Code command-line flag that takes a pull request, was extended in version 2.1.119 to accept GitLab merge-request URLs, Bitbucket pull-request URLs, and GitHub Enterprise PR URLs. The release also changed `owner/repo#N` shorthand links in Claude Code's output. Those links now use the host of your git remote instead of always pointing at github.com.